Priya maintains a greenhouse-monitoring tool server and has been starting it by hand in a second terminal each time she tests her Rust chatbot. She wants one command to bring up both.

A Model Context Protocol (MCP) client written in Rust with the rmcp crate can launch the server itself. In the official MCP client tutorial (version 2026-07-28), the `connect_to_server` method of the `MCPClient` struct takes the command and arguments supplied on the command line and spawns the server as a child process:

```rust
let mut command = Command::new(&server_args[0]);
command.args(&server_args[1..]);

let process = TokioChildProcess::new(command)
    .with_context(|| format!("Failed to spawn server process for {:?}", server_args))?;

let config = ClientConfig::new(
    ClientCapabilities::default(),
    Implementation::new("mcp-client-rust", "1.0.0"),
);
```

The `ClientConfig` names the client `mcp-client-rust`, version `1.0.0`. Without it, the client would report rmcp's own crate name and version. The method fails with "Client is already connected to a server" if a session is already open.